`kubernetes/server/Dockerfile` and `kubernetes/dispatcher/Dockerfile` build the server and dispatcher images for self-hosted Claude Managed Agents on Kubernetes. Each is passed with `-f`, with the release archive's top directory (`.`) as the context. `PLATFORM` holds the nodes' architecture, such as `linux/amd64`, while `REGISTRY` and `TAG` hold your registry and the release version.

```bash
docker buildx build --platform "$PLATFORM" -f kubernetes/server/Dockerfile -t "$REGISTRY/cma-server-image:$TAG" --push .
docker buildx build --platform "$PLATFORM" -f kubernetes/dispatcher/Dockerfile -t "$REGISTRY/cma-dispatcher:$TAG" --push .
```

The sandbox image is the exception: it has no `-f` flag and builds from the context `kubernetes/sandbox`.